Permissions are the part a drone-inspection reporting startup keeps second-guessing. It is moving an Amazon S3 bucket, used as Enterprise Frontier Safeguards (beta) customer-owned storage for Claude workspaces, to a new KMS key, and it created the IAM roles with its own tooling. Which identities need the new key?

On the role side, every role except `media-erasure` must be able to use it. That includes the write conditions of the `transcripts` and `review` roles wherever they name the key.

On the key side, the new key's policy must let Amazon S3 call `kms:GenerateDataKey`, as the key policy in the setup file does. S3 Inventory needs that permission to deliver its daily reports.

These edits come after deleting the External Storage and before setting the new default encryption, registering the bucket again, and activating it.